# Briefing: How Credentials Can Leak from a Claude Security GitHub Action Scan

**Subject.** The Claude Security GitHub Action, Anthropic's vulnerability scanner for pull requests and repositories.

**What the sandbox covers.** A scan has no network, no `sudo` and no access to the job's token. It can spend the model credential without holding it.

**What it does not cover.** Whatever the scan reads can leave by a model request or by the review.

**Where a credential from the code may show.** Anthropic names four places: a review, a job summary, a code scanning upload and a report handed to a second job. Masking in them is a model's best effort. Anthropic gives a further caution about results: a clean review does not prove that vulnerabilities are absent.

**The second-job handoff.** The setting `suggest_patches: later` leaves suggested fixes to a second job. Where a finding needs a new fix, the report travels to that job in an artifact. The artifact is kept for one day, and anyone who can read the repository can download it.

**Required precautions.**

- Leave no credential in the checkout.
- Leave none in `claude_args`, the extra arguments for Claude Code, or in `model_base_url`, the URL of a model gateway.
- Keep no other secret in a variable whose name starts with `CLAUDE_` or `LC_`.